**We still run a Claude 4.6 model on Amazon Bedrock. I was going to pin an older release of the Rust SDK for it. Which version should I pin?**

None: for Claude 4.6 and earlier on Amazon Bedrock, there is no older Rust release to pin. The `anthropic` 0.0.x versions aren't an option either, as they are a community crate with a different interface, and the official SDK starts at 0.1.0.

Set the `anthropic-version` header on the call instead. For these models on Bedrock, add:

```rust
.header("anthropic-version", "bedrock-2023-05-31")
```

If your client comes from the `anthropic::platforms::bedrock_mantle` module, the value is different:

```rust
.header("anthropic-version", "2023-06-01")
```